# Troubleshooting: Claude API prompt cache misses despite `cache_control` markers

**Symptom.** Requests carry `cache_control` breakpoints, but little or nothing is read from the cache.

**Background.** Prompt caching on the Claude API is a prefix match over the rendered prompt, in the order `tools`, `system`, `messages`. A change at any position invalidates everything after it. Find where the misses begin, then match a cause below.

**Misses begin partway through the history.** Look for code that inserts a reminder for one turn and strips it from the next request. That removal edits the history, and the cache misses from the point of the edit. On Claude Fable 5.2, Claude Mythos 5.2, Claude Fable 5.1, Claude Mythos 5.1, Claude Opus 5.6, Claude Opus 5.5, Claude Sonnet 5.6, Claude Sonnet 5.5 and Claude Haiku 5.5, it also invalidates every thinking block that comes later. Stop deleting: earlier reminders stay in `messages`.

**The whole cache is lost after a tool change.** Tool definitions render at position 0, so adding one, dropping one or shuffling their order invalidates the entire cache. Sort tools by name so that serialization is deterministic. If the application swaps tool sets to express modes, pass the mode as message content instead, or give Claude a tool that records the transition.

**The whole cache is lost after a model change.** Caches are scoped to a model. Moving a conversation to a different model invalidates all of it, so hold the model fixed for the conversation.

**Nothing is ever read.** Compare the openings of two requests. If the first 1K tokens differ every time, no reusable prefix exists. The marker then pays the cache-write premium on each request and earns zero reads. Remove `cache_control` from such prompts.